`hs_sales_email_last_replied`, `hs_email_open`, `hs_analytics_last_visit_timestamp` and `num_contacted_notes` are the HubSpot fields behind engagement scoring in the lead-triage skill of Anthropic's small-business plugin. In that order, they supply the reply signal, the email open count, the site visit and the outreach volume. The open count is used only if it falls within 30 days. A separate field, `createdate`, gives the lead's age, which feeds the urgency score rather than engagement.